**Worked example: which batched requests were billed?**

A team ran two article-summary jobs through the Message Batches API, which processes Claude API Messages requests asynchronously. Both batches have ended, and the team wants to know which requests cost money.

The starting point is `request_counts`, an object in the response of `messages/batches/retrieve`. It reports how many requests are still processing and how many landed in each result type. Batch A held 5,000 requests and shows:

```json
{"processing": 0, "succeeded": 4700, "errored": 50, "canceled": 0, "expired": 250}
```

Batch B held 2,000 requests, and an engineer stopped it partway:

```json
{"processing": 0, "succeeded": 800, "errored": 0, "canceled": 1200, "expired": 0}
```

Once a batch ends, each request in it has one of four results: `succeeded`, `errored`, `canceled` or `expired`. The last three carry no charge. In batch A that leaves 300 requests unbilled, and in batch B it leaves 1,200.

The 50 `errored` requests hit a failure, such as an invalid request or an internal server error, so no message was created for them. Each one has a `result.error` value in the API's standard error shape.

The 250 `expired` and the 1,200 `canceled` requests have something in common: none of them reached the model. Their causes are different. Batch A arrived at its 24-hour expiration before those 250 requests could be sent. Batch B's 1,200 were still unsent when a user canceled the batch.